Finding a Zoom Mail API path and learning an orchestration pattern are handled in two different places in the rest-api skill of the partner-built Zoom plugin for Claude. Orchestration patterns belong to the `../examples/` folder, which should not be treated as the canonical origin of path names. Discovery and inventory of endpoints belong to the file whose methods and paths were generated from the Zoom API Hub `paths` object, namely `references/mail.md`.